`wp-content`, a component of the Wordpress MCP plugin in the Claude marketplace, manages WordPress content through the MCP Adapter. Its listing says to use it when the user asks to "create a post", "edit a page", "publish content", "update my WordPress site", "draft a blog post" or "manage media". These phrases are part of a longer list of example requests.